# Questions and answers: delegation and trust in AI Fluency for Scientists

**What will a learner be able to do after the course?**
AI Fluency for Scientists (beta), on Claude Academy, names three outcomes. Learners can get help analyzing sensitive data while not sharing that data. They can ask for checkable answers that show code, assumptions and sources. They can also delegate a complete workflow and test whether to trust what comes back.

**How does delegating a workflow differ from chatting?**
In a chat the scientist directs each step, so time is saved only while the scientist is present. Agentic work means handing over the whole workflow and testing the result. This part of the course produces a tested skill that performs part of the learner's work and an agent that delivers a weekly report on the learner's field.

**What should a scientist do with a better benchmark score?**
That should be decided beforehand. The 3-minute lesson 39, "Decide what each score would change", holds that a result has value only when it alters what you do. The learner writes a rule in advance, reruns their personal benchmark when a new model is released, and follows the rule.

**Where do candidate rules come from?**
Claude proposes them. In the course chat, the learner asks Claude to run the benchmark, examine the items that it fails, and consider what the learner could do differently if a future model passed those items reliably. The request asks for three rules, from which the learner picks one. Whatever the rule changes, checks that protect patients or that a regulator requires remain.